**How do I get started with updating the Claude app on Android?**

*Question:* I just switched to an Android phone and everything is still unfamiliar. A friend said my Claude app might be behind because I don't see the newest features. What do I open first, and where do I tap?

*Answer:* Open the Google Play Store app first, then look at the top right of the screen for the profile icon and tap it. Those two actions begin a manual update of Claude for Android. From there, three taps remain: "Manage apps & device," then "See details" under Updates available, then "Update" next to Claude for Android.